**Question:** Which credential gives the broadest reach into the Compliance API, and where does it come from? I've hunted all over Claude Console.

**Answer:** You want a Compliance Access Key, and it's created in claude.ai rather than in Claude Console. The primary owner or an organization owner has to create it. This is the key type for full Compliance API access: the Activity Feed plus chats, files, projects, sessions, users, organization metadata, and organization settings. Its prefix is `sk-ant-api01-...`. The key that Claude Console offers for the Compliance API, the Console Admin API key, is meant for Activity Feed access. A standalone Claude Console organization, meaning one with no parent organization, can't create a Compliance Access Key.